**Claude for M365 help desk: three common situations in Word**

These entries apply to Claude for M365, the set of add-ins that brings Claude into Excel, PowerPoint, Word, and Outlook.

**"I want Claude to revise my document, and I need to see what it changed."**
Use Claude for Word. It drafts, redlines, and reviews documents, and it works with tracked changes. It also supports comment-driven editing, so a document that has come back from colleagues with comments on it is a fit for this add-in too.

**"My prompts are long and I am tired of typing them."**
Dictation addresses this. It is a Claude for M365 feature for speaking a prompt in place of typing it. A reviewer with a detailed set of instructions for a redline can say those instructions aloud.

**"The task depends on information outside my document, and I repeat it every month."**
Look at Connectors and Skills, which Claude for M365 supports as ways to extend Claude. Together they add two things: external context and reusable task recipes. External context is relevant when the open file does not hold everything the job needs. A reusable recipe is relevant when the same kind of job, such as a monthly report review, keeps coming back.

A quick way to sort these: seeing and reviewing edits is a matter for Claude for Word's tracked changes, entering prompts by voice is Dictation, and extending what Claude knows or reusing a task is Connectors and Skills.